Backing up data, migrating it, or meeting a compliance requirement can call for an organization's Claude data in bulk. Claude Enterprise supports all three purposes with its organization data export, which is a bulk data export. An administrator preparing a backup, for instance, would turn to the export of organization data to obtain that copy from Claude Enterprise.